**Releasing the Claude Agent SDK for Python**

The Claude Agent SDK for Python, kept in the GitHub repository anthropics/claude-agent-sdk-python and published on PyPI as `claude-agent-sdk`, has two release paths. The automatic path is triggered by a version bump of the Claude Code CLI that is bundled with the package. The manual path is triggered through the GitHub Actions UI. The two differ in how they start but share their final stage, since both call the same reusable workflow, `build-and-publish.yml`.